When your forward proxy is about to get a new CA (certificate authority), the MCP tunnel stack images that you built for it in Claude Enterprise need rebuilding twice. The first build comes before the change and includes both certificates, old and new. The second comes afterward and includes the new one alone. Each round ends with pinning the digests and applying the change. The file that you edit each time is `forward-proxy-ca.crt`, and the period around that first build is the only one in which it contains two CAs.